**How do engineers on my team get into the Claude Console for our Claude Platform on AWS organization? I was looking for a way to pre-create their users.**

Pre-creating isn't needed. Access is federated through AWS IAM, and each person's Claude Console user is provisioned just-in-time, meaning at their first sign-in.

Each engineer does the following:

1. Assumes an IAM role that has the `aws-external-anthropic:AssumeConsole` permission.
2. Opens the **Claude Platform on AWS** service page in the AWS Console.
3. Selects **Admin** or **Developer** and clicks **Sign in**.

The AWS Console then issues a JWT (JSON Web Token) and redirects the browser to `platform.claude.com`. Your part is giving the engineers a role with that permission.